**Review Memo: Four Proposals to Shrink Our Context**

Our research agent uses Claude Haiku 5.5 on the Claude API. Preserved thinking applies to that model, so an edit to an earlier turn invalidates every `thinking` block after it. Causes of such breaks are graded in Tiers 0 to 4. Tiers 0-2 are fixed once and stay fixed, while Tiers 3-4 recur in each conversation that reaches them and call for measurement before a decision. All four proposals land in the recurring group.

**A. Prune old tool results.** Rejected. This is prefix surgery to save cost, Tier 4, and no workaround exists.

**B. Delete content after a cache breakpoint.** Rejected on the same grounds. Snipping, a missing predecessor and an unrecorded strip-and-retry share the tier. The stop rule has an exception: a secret, personal data or injected text should still be removed.

**C. Rolling truncation.** Tier 3, along with tail-kept compaction and a pinned document rewritten every turn. Measure the drops, then decide.

**D. Background compaction.** A second request would write the summary while the session continues, and the summary would then be swapped in. This is Tier 3 as well and needs the same measurement.

**Constraint on C and D.** We have not adopted the `compact-2026-09-04` beta (on-demand compaction), and without it no Tier 3 pattern has an append-only client-side form. Shipping one means either sending `drop_block` from the swap onward, which silently loses that reasoning, or stripping the thinking from the kept turns.

**Recommendation.** Use simple compaction, done synchronously, which is the recommended shape without the beta. Report drops per conversation, because one stale block fails again on every later request that replays it.